**What is RAG actually doing underneath? The explanations I've read are full of jargon.**

Retrieval-augmented generation (RAG) comes down to three ideas. First, text gets converted into numbers, called embeddings. Second, those numbers are stored efficiently, typically in a vector database. Third, when someone asks a question, mathematical similarity is used to find the stored content relevant to it.

Claude Academy's "Building with the Claude API" course shows this in Python: it splits a report into sections, embeds each section, stores the embeddings along with their text, embeds the question, and then retrieves the sections whose embeddings are closest to the question's embedding by cosine distance.